`createStream`, a method on `$client->messages` in the Anthropic PHP SDK, returns a Claude API response as a stream delivered over Server-Sent Events (SSE). It is called like `create`, with `maxTokens`, `messages` and `model`, and a `foreach` loop reads the events.

```php
use Anthropic\Messages\Model;

$client = new Client();

$stream = $client->messages->createStream(
    maxTokens: 1024,
    messages: [['role' => 'user', 'content' => 'Hello, Claude']],
    model: Model::CLAUDE_OPUS_5_6,
);

foreach ($stream as $event) {
    echo $event->type . PHP_EOL;
}
```

Streaming depends on an HTTP client that returns the response body incrementally.